# Design note: request validation that depends on the Claude API version

A client that builds Claude API requests should know which API version it sends, because versions `2023-06-01` and `2026-10-21` reject different things with a 400 `invalid_request_error`. A 400 is not retryable, so these checks belong in the request builder.

**Sampling parameters.** Under `2023-06-01`, the valid range for `temperature` is 0.0 to 1.0, and a value outside it fails. Under `2026-10-21`, the range no longer matters: the presence of `temperature`, `top_p` or `top_k` is a 400 on every model. Some models, such as Claude Opus 5.6, have these three parameters removed as a model-specific rule, so staying on the older version does not make them safe everywhere.

**Content block placement.** Version `2026-10-21` refuses two arrangements of blocks. One is a `document` block sitting directly in an `assistant` message. The other is a `text` block with non-empty `citations` inside a `user` message. The builder should inspect each message's role together with its block types.

**Other parameter checks.** Two more validation errors are worth catching before sending. A `max_tokens` value above the model's limit returns a 400, and so does a tool definition whose schema is invalid.

The proposed builder therefore takes the API version and the model ID as inputs. For `2026-10-21` it drops all three sampling parameters and flags the two block placements. For `2023-06-01` it range-checks `temperature` when the model accepts it. In both cases it compares `max_tokens` with the model's limit and validates tool schemas.